**A package name one character away from a familiar one**

Typosquats are packages named to resemble well-known ones, so reviewers and supply-chain scanners grow suspicious when an unfamiliar name shows up in a diff. Upgrading a Claude API project to the `anthropic` Python SDK 1.x can trigger that reaction. One line of provenance answers it: the new package is the SDK's own HTTP dependency, the maintained `httpx` fork by the original `httpx` author, published by Pydantic on the 2.x version line. Its name is `httpx2`, hosted at `github.com/pydantic/httpx2`.